**Finding per-question scores from the Claude Cookbook RAG evaluation**

Averages do not show which individual questions a retrieval augmented generation (RAG) pipeline got wrong, so the Claude Cookbook's RAG guide (July 2, 2024) also keeps question-level results. In Python, a pandas DataFrame collects the columns `question`, `retrieval_precision`, `retrieval_recall`, `retrieval_mrr` and `e2e_correct`, where MRR stands for mean reciprocal rank and e2e for end-to-end. The console message after saving mentions `evaluation_results_one.csv`, but the file actually written is `evaluation_results_detailed.csv`:

```python
df.to_csv("evaluation/csvs/evaluation_results_detailed.csv", index=False)
```